Jupyter notebooks, according to the Claude Cookbook guide "Classification with Claude," are excellent for rapid iteration and exploration, but a production classification system needs more robust evaluation infrastructure. The guide names five needs: larger test sets of hundreds or thousands of examples, not just its own 68; A/B testing of prompt variants with different phrasings, structures and approaches; comparisons across Claude models such as Haiku vs Sonnet; regression detection, so that prompt changes don't accidentally hurt accuracy; and version control that tracks prompt performance over time.